Gareth is an Owner of his university department's Claude organization, which runs on an older Enterprise plan with Standard and Premium seats. A new research programmer has a Standard seat and needs Claude in her terminal. Meanwhile, a staff member who no longer writes code still holds a Premium seat.

The programmer needs Claude Code, the command line tool for Claude models, and on older Enterprise plans it comes only with Chat + Claude Code seats or Premium seats. Owners can purchase or reassign those seats in Organization settings > Organization.

Gareth therefore has two options on that settings page. He can reassign the existing Premium seat to the programmer, or he can purchase another Premium seat. An Owner whose older Enterprise plan uses Chat and Chat + Claude Code seats does the same with Chat + Claude Code seats.